Before enabling automated session reviews for a sports-statistics chatbot, a developer drafts a request for the cloud administrators. The company runs self-hosted Claude Managed Agents on two providers and wants each prerequisite handled in one ticket.

Risk detection has one provider-specific step on each.

For Claude Models on Google Cloud (Google managed), an organization policy must allow a model feature. In the policy

```
constraints/vertexai.allowedPartnerModelFeatures
```

allow this value:

```
publishers/anthropic/models/claude-haiku-5-5:structured_outputs
```

For Microsoft Foundry, compare the deployment's name with the model ID. If the two differ, as they do when a team names a deployment after its project, map the model ID. The mapping step applies only when the names differ.

The ticket therefore has two lines: the policy entry for Google Cloud and the name comparison for Foundry.